**Q: I assumed Claude Desktop extensions were Node-only, and that my users would all have to install Node.js first. Is that right?**

Both assumptions are off. Desktop extensions, the one-click packages for local MCP (Model Context Protocol) servers, support three kinds of server: Node.js, Python and binary. A server written in Python or shipped as a binary can therefore be an extension too. As for the installation step, Claude Desktop comes with its own built-in Node.js environment, so your users don't need to install Node.js to run a Node.js extension.